**Q: Someone changed permissions in our key management service last quarter and we noticed late. Can Claude Platform notify us if it can't use our encryption key anymore?**

Organization webhooks, which are in beta, gained two event types for this on November 16, 2026. Both concern customer-managed encryption keys, meaning keys that live in your own key management service.

- `external_key.failed`: Anthropic sent this when your key management service kept refusing the key.
- `external_key.recovered`: Anthropic sent this when the key worked again.

The failure event was tied to continued refusal of the key. A sensible handler raises an alert on the first event and clears it on the second.